**Porting explicit client settings from Python to another SDK**

Hard-coding both identifiers for Claude Models on Google Cloud (Anthropic managed) looks like this with the beta Python client:

```python
from anthropic import AnthropicGoogleCloud

client = AnthropicGoogleCloud(
    project="my-project-id",
    workspace_id="wrkspc_01AbCdEf23GhIj",
)
```

Moving to Go means writing `Project` and `WorkspaceID`. Java calls `.project()` and `.workspaceId()`, whereas Rust calls `.project()` and `.workspace_id()`. TypeScript and PHP change only the workspace name, to `workspaceId`. C# sets `GoogleCloudClientOptions.Project` and `GoogleCloudClientOptions.WorkspaceId`.